A community volunteer in India keeps meeting families who cannot say what is happening in their own lawsuits, even though court websites exist. She wonders why those sites do not help. Anthropic's case study on the legal-tech nonprofit Adalat AI describes this as a deep information access crisis for litigants, meaning the people who are parties to a case. It names three obstacles on most court portals: non-intuitive navigation, multiple CAPTCHAs, and content that is overwhelmingly in English. Together these make the portals effectively unusable for low-income or non-English-speaking communities, and families often have no idea where their cases stand. Adalat AI's response was a national WhatsApp helpline, built on the Claude API, that provides multilingual legal information.